**How to work up to your first custom skill in Claude**

A skill gives Claude specialized knowledge or a workflow to follow. Skills are available on Free, Pro, Max, Ultra, Team, and Enterprise plans, and they require code execution to be enabled. Anthropic recommends four practices, which fit together as a sequence.

1. **Use the pre-built skills first.** Anthropic supplies built-in skills for Excel spreadsheets, Word documents, PowerPoint presentations, and PDFs. Try them before writing your own, so that you understand how skills work. Asking Claude to "Create a PowerPoint presentation about Q3 results" shows the PowerPoint skill being picked up automatically when the capability is enabled.

2. **Divide your work by purpose.** List the jobs you want to teach Claude, then plan a separate skill for each purpose. If your list holds brand guidelines, weekly status reports, and meeting summaries, that is three skills. A single skill meant to do everything is the pattern to avoid.

3. **Write a clear, specific description.** The description is what tells Claude when to invoke the skill. "Helps with reports" says little about timing. "Use when drafting the weekly status report for the support team" names the occasion.

4. **Upload, then test.** Add the skill in Customize > Skills and try it with a few different prompts to confirm that it works as expected. Vary the wording between attempts. If Claude doesn't use the skill, verify that it is toggled on and check that its description clearly explains when it should be used.